`thinking`, `speed`, `output_config.effort` and `output_config.task_budget` follow a three-step order on each server-side fallback attempt under the Claude API beta `server-side-fallback-2026-07-01`:

1. The value on the `fallbacks` entry.
2. The request's value, if the fallback model supports it.
3. The fallback model's default, with no error.

The `server-side-fallback-2026-06-01` beta behaves differently for three of them. Unsupported `thinking`, effort or task budget returns a 400 error there, and the fix is to set the whole field on the entry.